**Wrapper function has to support two credential types**

*I maintain a small shell helper around the Claude API. Some teammates use API keys, others sign in with `ant auth login`. Can one auth header cover everybody, or do I branch?*

Branch on the kind of credential, because that is what determines the header. An API key is sent in `x-api-key`. An access token from `ant auth login` is sent in `Authorization` as a bearer token, and `x-api-key` is not an option for it, as that header is only for API keys. For the teammates on the `ant` CLI, your helper can build the header like this:

```bash
-H "Authorization: Bearer $(ant auth print-credentials --access-token)"
```

Should the helper also run in CI, Workload Identity Federation is the method for that environment.